**Showing an unfinished round**

A user may open an extra hillclimb dashboard while a round is only partway through its cases. The `claude-api` skill's rules for custom eval and hillclimb pages keep that dashboard readable across the whole run: it remains one file, overwritten after each finished step or round, with lengthy content folded away by default. The round still in progress is flagged with a label of the form `N/M cases`.